**Will my sync job flood the Activity Feed? It reads Claude Tag settings every few minutes and often writes back the same values.**

Most of that traffic leaves no trace. With the Claude Tag API (beta, Claude Enterprise organizations only), the Activity Feed records nothing for `GET` requests, and nothing for a request that changes nothing. The exception is a request that sends a secret, which isn't covered by that no-change rule. Requests refused before anything is stored are also left out.

For the job's real changes to appear, the Compliance API must be on for your organization when they happen. Changes made before it was first turned on, or during a period when it's off, aren't recorded.